Two engineers at a bike-sharing company disagree in a pull request. One wrote that "Claude on Google Cloud" is run by Google, and the other insists Anthropic runs it. Both are partly right, because Google Cloud has two Claude offerings.

Each cloud platform for Claude is either Anthropic-operated or partner-operated.

Anthropic-operated:
- Claude Platform on AWS (AWS)
- Claude Models on Google Cloud (Anthropic managed)
- Microsoft Foundry (Microsoft Azure)

Partner-operated:
- Claude Models on Google Cloud (Google managed)
- Amazon Bedrock (AWS), which is documented both as Claude in Amazon Bedrock (`bedrock-mantle`) and as Claude on Amazon Bedrock (`bedrock-runtime`)

The words in parentheses settle their argument: "Anthropic managed" and "Google managed" are separate platforms. AWS has the same kind of pair, with Claude Platform on AWS operated by Anthropic and Amazon Bedrock operated by the partner. Feature availability varies by platform, so their design notes should use the full platform name.